**I've got several tabs open through the browser toolset in Claude's beta Messages API. How does the "current" tab get changed so later actions land on a different one?**

The `switch_tab` action does this. Its input, `BetaBrowserSwitchTabInput`, has a single required field, the string `tab_id`, which names the tab to switch to. That tab becomes the active tab, meaning the one that actions without a `tab_id` apply to. After the switch, a `scroll` or `get_page_text` call that leaves out `tab_id` acts on the newly active tab. A call block with illustrative IDs:

```json
{
  "type": "tool_use",
  "id": "call_1",
  "name": "switch_tab",
  "toolset_name": "browser",
  "input": { "tab_id": "tab-2" }
}
```